Revoking a certificate authority (CA) on a Claude Enterprise MCP tunnel takes effect at once: requests fail immediately on any install that still uses it, until an Owner adds the CA again or you replace it. An Owner (Owner or Primary Owner) revokes it under **Certificates** on the tunnel's page in claude.ai. During a replacement, identify the old CA by the old fingerprint that you recorded, and request revocation only after each install serves the new certificate and a tool-call test passes.